A due-diligence prompt for Claude works well when it has three parts. It states the decision that the analysis feeds, names the documents Claude will work from, and spells out the deliverables expected back, such as a research memo and a downloadable model. In a biotech example written for Claude Opus 5.5, the decision anchor was an upcoming Phase III readout and the documents were the 10-K, 10-Q, proxy, trial protocol and patent filings. The structure can be reused for any company under evaluation.